**Archive Deployment with curl on the Claude API**

Archive Deployment can be called at `api.anthropic.com` as a POST with no request body. It archives the Claude Managed Agents (beta) deployment whose ID is in `$DEPLOYMENT_ID`. The request declares `Content-Length: 0` and passes the API key from `$ANTHROPIC_API_KEY` as a bearer token in the `Authorization` header.

```bash
curl https://api.anthropic.com/v1/deployments/$DEPLOYMENT_ID/archive \
    -X POST \
    -H 'Content-Length: 0' \
    -H 'anthropic-version: 2026-10-21' \
    -H 'anthropic-beta: managed-agents-2026-04-01' \
    -H "Authorization: Bearer $ANTHROPIC_API_KEY"
```